An invoicing web app written in Java receives supplier PDFs as incoming streams, and it also generates some statements in memory. To get either kind to Claude, the developer writes each one to a temporary folder, uploads it from there, and deletes the temporary copy.

The detour through disk is unnecessary. The Claude Files API, which stores an upload and returns an ID for use in messages, takes several input forms in the Anthropic Java SDK. `FileUploadParams.builder().file(...)` accepts a path such as `Paths.get("/path/to/doc.pdf")`, an `InputStream`, or a `byte[]`. The supplier stream can be passed as it is, and the generated statement can be passed as its byte array:

```java
FileMetadata meta = client.files().upload(
    FileUploadParams.builder()
        .file(statementBytes)  // a byte[]
        .build());
```

This `client.files()` call needs SDK 2.56.0 or later and no beta header.